The Delete Invite endpoint of the Claude API removes a pending invite to an organization. It is called with the HTTP method DELETE on a path that ends in the invite's ID:

```
DELETE /v1/organizations/invites/{invite_id}
```

Its target is an invite that is still pending. When the deletion succeeds, the Claude API answers with a small object whose `type` is `"invite_deleted"` and whose `invite_id` identifies the invite that was removed.